**`minLength` is standard JSON Schema, so surely Claude's structured outputs accept it as is?**

Being standard isn't enough, because Claude's structured outputs support only a subset of the JSON Schema language. `minLength` falls outside that subset, and so do `maxLength`, `minimum` and `maximum`, which are examples rather than a full list.

What you see depends on the SDK. Most Claude SDK helpers drop such a keyword from the schema they send and add it to the field's description, so `minimum: 100` turns into the text `{minimum: 100}`. The Java SDK does no such rewriting. Its local schema validation, a check that runs without sending a request, rejects unsupported constraints.